**Q: A coworker swears Claude's code execution is sometimes free. I figured the sandbox always shows up on the bill. Who's right?**

Your coworker. On the Claude API, code execution carries no additional charge when the same request includes web search or web fetch at version `web_search_20260209`, `web_fetch_20260209`, or later. You still pay standard token costs. The waiver covers two things in that request: the code execution behind dynamic filtering (where Claude filters search or fetch results in the sandbox before they reach the context window) and any code Claude runs directly.

It applies per request. When neither of those web tools is included, standard code execution pricing applies.